**Anthropic took action on my Claude account after someone filed a copyright report. I think it's wrong. How do I push back?**

You can submit an appeal or, where available, a counter-notification. These options apply when Anthropic acted on your content or your account as a result of a copyright report. The instructions are in the communications you received about the action taken, so start by rereading those messages. A counter-notification is offered only where available, so it may not be open to you. If you are uncertain whether to appeal or to submit a counter-notification, you may want to consult a lawyer.